**Q: We don't let members add their own plugins. Does that mean they can't make skills either? I only see plugin buttons in Claude Desktop.**

They can still make skills. In Claude for Government, **Let members create skills** is its own setting and is on by default. It lets members create or upload skills, and it applies to Claude Desktop 1.25927.0 or later and to Claude for Microsoft 365. In Claude Desktop, members do this through the buttons you noticed, **Create a plugin** and **Upload plugin**. While **Let members add their own plugins** is off, those two options add only skills. Should you later turn skill creation off, skills that members already made keep working.